A developer adding quest dialogue to a role-playing game tries Fable 5.2 on the Claude API. Even a minimal one-message request fails, and an afternoon of trimming fields makes no difference. The response is a `400 invalid_request_error` that reads: "In order to access this model, your organization or workspace must have data retention enabled."

The payload is not at fault. Fable 5, 5.1 and 5.2 and Mythos 5, 5.1 and 5.2 require 30 days of data retention. When the organization or workspace is set to zero data retention (ZDR), or to any period below 30 days, all requests to these models return this error, including perfectly valid ones. ZDR is possible with them only if Anthropic expressly authorizes it. The developer should check the retention configuration of the organization and workspace before debugging the request body any further.